An IT lead at an engineering firm routes Claude Desktop through the company's gateway. His onboarding note tells staff to pick the larger-window option before loading long specifications, and he wants to know whether that step is still needed.

For newer models it isn't. Claude Desktop v2.19675.0, released 2026-10-01, changed the default context window, the number of tokens a model can take in at once, for third-party (3P) deployments behind a gateway or custom base URL. The default became 1M tokens for Opus 4.7 and later, Sonnet 5 and later, and Fable 5 and later. Previously it was 200K unless the "1M context" option was picked. He can drop the step for those models once computers are on v2.19675.0 or later. The change didn't cover earlier model versions.